After an upgrade, the collector at Dmitri's food delivery startup finally takes traces on the standard path. Claude spans still go to an old custom path that he set earlier, and he worries that changing it means digging up the collector's authentication token again.

The custom path lives in `traces.endpoint_url` on his telemetry destination, a registered OpenTelemetry endpoint among the Claude API's beta organization endpoints. On an update, setting it to `null` removes it:

```json
{"traces": {"endpoint_url": null}}
```

The API then posts traces to the destination's base `endpoint_url` with `/v1/traces` appended. A change of `traces.endpoint_url` alone keeps the registered headers, so Dmitri's `authorization` header stays in place.

On create, `null` has a simpler meaning: it is the same as leaving the field out. A setup template can therefore carry `null` there for collectors that use the standard path.